A developer at a board-game publisher keeps infrastructure settings in version control and wants a full definition of how the rules-question bot, running under the IAM role `inference-worker`, is admitted to the Claude API.

That definition is a federation rule in Workload Identity Federation:

```json
{
  "name": "prod-inference",
  "issuer_id": "fdis_...",
  "match": {
    "subject_prefix": "arn:aws:iam::123456789012:role/inference-worker",
    "audience": "https://api.anthropic.com"
  },
  "target": { "type": "service_account", "service_account_id": "svac_..." },
  "workspace_id": "wrkspc_...",
  "oauth_scope": "workspace:developer",
  "token_lifetime_seconds": 600
}
```

`issuer_id` identifies the registered federation issuer, here the account's AWS STS issuer. `match` checks the role ARN in the token's `sub` claim and the audience passed to `GetWebIdentityToken`. `target` names the Anthropic service account that the role maps to. The example also sets a workspace, the `workspace:developer` scope, and a 600-second token lifetime. The values work in the Claude Console wizard or the Admin API.